**Create Action URL (Claude API, beta user profiles API)**

Create Action URL is an endpoint in the beta user profiles API of the Claude API. It creates a link for one user profile, and that link sends the profile's end customer to the Verification Portal. The caller identifies the profile by its ID in the request path and names the action in the request body. The response contains the URL to hand to the person who takes that action.